**Checking my notes on the Zoom Video SDK for Windows: all five incoming live stream callbacks start with a success flag, but only four get the stream key ID. Do I have that right?**

You do. In the Zoom plugin's Windows reference for `IZoomVideoSDKDelegate`, every incoming live stream callback begins with `bool bSuccess`. `onBindIncomingLiveStreamResponse`, `onUnbindIncomingLiveStreamResponse`, `onStartIncomingLiveStreamResponse` and `onStopIncomingLiveStreamResponse` then receive `const zchar_t* strStreamKeyID`. The fifth, `onIncomingLiveStreamStatusResponse`, receives a list of `IncomingLiveStreamStatus` instead. Changes in live stream status come through a separate callback, `onLiveStreamStatusChanged`.

```cpp
void onStartIncomingLiveStreamResponse(bool bSuccess, const zchar_t* strStreamKeyID) override {}
void onIncomingLiveStreamStatusResponse(bool bSuccess,
                                        IVideoSDKVector<IncomingLiveStreamStatus>* list) override {}
```